More than two-thirds of participants took up Claude for Excel, and more than 7,000 employees were actively working with Claude a few weeks after receiving access. These two numbers describe only the pilot phase of the Claude rollout at Bain & Company, a firm of 19,000 employees. They were published on August 25, 2026, when Bain and Anthropic announced their global partnership.